**`IZoomSDKAudioRawDataDelegate` callbacks**

`IZoomSDKAudioRawDataDelegate` is the interface that a Zoom Meeting SDK for Linux app subclasses to receive raw audio. The Zoom plugin's Linux guide overrides two of its callbacks. `onMixedAudioRawDataReceived(AudioRawData* data)` delivers PCM audio mixed from all participants. `onOneWayAudioRawDataReceived(AudioRawData* data, uint32_t node_id)` delivers the audio of a specific participant. An `AudioRawData` object exposes its bytes through `GetBuffer()` and their length through `GetBufferLen()`.

```cpp
void onMixedAudioRawDataReceived(AudioRawData* data) override {
    // Process PCM audio (mixed from all participants)
    pcmFile.write((char*)data->GetBuffer(), data->GetBufferLen());
}

void onOneWayAudioRawDataReceived(AudioRawData* data, uint32_t node_id) override {
    // Process audio from specific participant
}
```